An engineer at a museum needs to put one ticket-request form, already designed in Form.io, onto a page of the museum's Angular site. The site is moving away from zone.js, and he worries about how the page will notice changes once the form is on it.

The formio-angular-form skill in the Form.io plugin for Claude covers this job. Its subject is embedding a Form.io form in an Angular application with the `<formio>` component from `@formio/angular`. Its topics include mounting the form, the event surface, the live `Webform` instance, and change detection under both zone.js and zoneless Angular. The last topic speaks to his concern, since the skill addresses the setup his site has today and the zoneless one it is adopting.